**Anthropic's directory (claude.ai/directory)**

Anthropic's directory, located at claude.ai/directory, is the catalog inside Claude where people find and add plugins and connectors. A developer whose plugin is ready can submit it there. The purpose of submitting is to let people on the Free, Pro, Max, Ultra, Team, and Enterprise plans add the plugin on claude.ai. Anthropic checks each submission before it is listed.